**Worked example: moving two linked workspaces to EFS**

A platform built on Claude has two customers, each with a linked workspace, which is a workspace tied to that one customer's user profile. Both customers will hold their own bucket under Enterprise Frontier Safeguards (EFS).

**Customer A is on Legacy zero data retention (Legacy ZDR).** EFS can't be switched on for a workspace in that state, so the engineer makes no attempt to attach a bucket to it. She creates a new linked workspace for Customer A and moves the customer's traffic over.

**Customer B is not on Legacy ZDR.** Here the engineer reviews what turning on EFS changes, then prepares one Admin API request that attaches the bucket and turns off Anthropic Human Review. In it, `safeguards_storage` and `transcripts_storage` both point to Customer B's bucket, because the two must match. Her code is in Java, so she looks for the names `safeguardsStorage` and `transcriptsStorage`, which PHP shares. A colleague working in C# or Go would use `SafeguardsStorage` and `TranscriptsStorage`.

The request can lead two ways:

- If it succeeds and Customer B uses a key that was not part of the request, the engineer attaches the key in a later request before sending anything through the workspace.
- If it returns `baa_confirmation_required`, she stops working on the existing workspace and creates a new linked workspace for Customer B in the Claude Console.